**`AudioRawData` in the Zoom Meeting SDK for Windows**

`AudioRawData` exposes raw audio and its properties in the Zoom Meeting SDK for Windows. Four methods are listed for it in the Windows reference of the Zoom plugin, which lives in Anthropic's knowledge-work-plugins repository.

| Method | Description | Returns |
|---|---|---|
| `GetBuffer()` | Audio buffer | `char*` |
| `GetBufferLen()` | Buffer length (bytes) | `uint32_t` |
| `GetSampleRate()` | Sample rate (Hz) | `uint32_t` |
| `GetChannelNum()` | Number of channels | `uint32_t` |